Two Claude models can share a base input price and still charge differently for reading a cached prompt prefix. Claude Sonnet 5 and Claude Sonnet 5.6 both list $2 per million input tokens, yet reads cost $0.20 on the first and $0.10 on the second. The reason is the cache hit multiplier: Sonnet 5 has the standard 0.1x, as do Claude Fable 5 and Mythos 5, while Sonnet 5.6, Sonnet 5.5, Opus 5.6 and Opus 5.5 have 0.05x. A third value, 0.025x, covers Claude Fable and Claude Mythos at versions 5.1 and 5.2.